**Q: I registered `example.com` as my connector URL, and it forwards to `www.example.com`. Redirects are harmless, aren't they?**

Not for a Claude connector. When the MCP server URL you registered redirects to another hostname, Claude drops the `Authorization` header as it follows the redirect. The redirect target receives an unauthenticated request and returns `401`, and the connection fails with "Authorization with the MCP server failed." Apex-to-`www.` forwarding, region routing, and vanity-domain-to-CDN redirects are common culprits. Check the response status and the `Location` header:

```bash
curl -sI https://your-server.example.com/your-mcp-path
```

If you see a `3xx` status pointing at a different host, register that target instead. The registered URL should be the one your server actually listens on.